Devraj, an integration engineer at a hospital, has read that Claude for Healthcare can pull a patient's clinical data and notes from a hospital's records server. He wants to read the code that makes the connection, so he opens the top-level `servers/` directory of Anthropic's anthropics/healthcare repository and finds a README saying nothing is there yet.

He is looking in the wrong folder. The FHIR connector is not kept in the top-level `servers/` directory, which is meant for standalone, customer-hosted MCP (Model Context Protocol) servers. It ships bundled inside the healthcare plugin instead, under `plugins/healthcare/servers/`. That path is where Devraj should look.

Since the connector comes with the plugin, installing the plugin is how he gets it:

```bash
/plugin marketplace add anthropics/healthcare
/plugin install healthcare@healthcare
```

The plugin's `fhir` skill connects to a hospital's FHIR R4 server, such as Epic, Oracle Health/Cerner, MEDITECH, athenahealth or any SMART-on-FHIR endpoint.